**`/invite @Claude`**

`/invite @Claude` adds Claude to a Slack channel so that Claude Tag can work there. Claude works only in channels it has been added to.

```text
/invite @Claude
```

Run the command in the channel's message box. Slack rejects `/invite` when it is sent from inside a thread. As an alternative, mention `@Claude` in a message, and Slack will prompt you to add it to the channel.